"404 User not found" is a Zoom REST API symptom listed in the common-fixes table of the partner-built Zoom plugin (anthropics/knowledge-work-plugins). The table says to check how the `me` keyword is used and to use `me` for User OAuth apps. The keyword takes the place of a `userId` in the path, as the plugin's common-errors reference shows:

```javascript
// CORRECT (User OAuth app)
fetch('https://api.zoom.us/v2/users/me', {
  headers: { 'Authorization': `Bearer ${userToken}` }
});
```